`saas-msa-review`, a skill in the commercial-legal plugin of Anthropic's claude-for-legal repository, is not one that a user calls directly. Its front matter includes these fields:

```yaml
name: saas-msa-review
user-invocable: false
```

The `/commercial-legal:review` command loads the skill instead, and it does so when it detects that the document under review is a SaaS or subscription agreement.